# Exercises: configuring client toolsets on the Claude Messages API

A client toolset (`computer_toolset_20260801` or `browser_toolset_20260801`) is one `tools` entry covering a fixed set of member tools. Its `configs` object adjusts members by name.

**1. Is this entry accepted?**

```json
{ "type": "computer_toolset_20260801", "defer_loading": true }
```

No. It returns an `invalid_request_error`. `defer_loading` goes on each member within `configs`, and every enabled member needs the same value, because tool search loads and expands the toolset as one definition.

**2. All enabled members defer, and the request's only tool search tool is deferred too. What is missing?**

The request needs a tool search tool that isn't deferred. Nothing else can surface the toolset.

**3. Where does the cache breakpoint go when members defer?**

It goes on a non-deferred tool. Keep `cache_control` off the toolset entry in that case, since the cached prefix excludes deferred definitions.

**4. Does `"screenshot": {}` in `configs` differ from leaving `screenshot` out?**

It doesn't. An empty object, an absent value and a restated default are equivalent.

**5. A developer disables all members to switch the toolset off. What happens?**

The API rejects it, and the correct move is to omit the entry. Unknown member names are rejected as well, along with any member field besides `enabled` and `defer_loading`.

**6. Can the entry be reused as an agent tool in Claude Managed Agents?**

Not currently. Managed Agents provides its own built-in agent toolset, MCP toolsets and custom tools.